Should an architecture firm have to confirm every month that it still wants to pay for its own Claude usage? The developer of a floor-plan annotation tool assumed so, and drafted a recurring "please re-confirm" prompt.

With Linked billing, a feature of Claude Platform OAuth that lets customers pay through their own Claude organization, approval is a one-time act. The firm approves the tool's OAuth app (the product's registration with Anthropic) once. That approval creates a connection, which ties the firm's Claude organization to the app. The connection lasts until one of the two parties ends it: either the firm or the developer can do so.

So the monthly prompt can be dropped. Since Claude Platform OAuth is in beta, this behavior can change, and the service might not be suitable for production use.